Marta runs operations for a small web agency whose client sites are hosted on IONOS CLOUD. Most of her day already happens in conversations with Claude, and she would like to look over the agency's cloud infrastructure and make changes to it from the same place. Her question is whether anything links Claude to that provider.

The Claude marketplace lists a plugin for this, named IONOS Cloud MCP. Its listing describes the purpose in one line: "Inspect and manage IONOS CLOUD infrastructure via MCP". That wording covers both halves of what Marta wants, because it names inspecting the infrastructure as well as managing it, with MCP as the means of connection.

To get the plugin, she opens its page at https://claude.com/marketplace/plugins/ionoscloud-mcp and selects "Add to Claude", a link that opens in a new tab.